A member of the Anthropic DevRel team sees that his entry is now on the private `main` branch, yet nothing has changed on GitHub at anthropics/claude-code-playground. He asks a colleague whether some automatic sync has failed.

Nothing has failed, because publishing to the public repository is manual. CONTRIBUTING.md describes the procedure: a maintainer exports from a clean checkout of the private `main`, reviews the full diff, and then commits and pushes by hand. The maintainer follows internal instructions while doing this, and those instructions are kept in the private repository. His entry will appear publicly only once a maintainer has gone through these steps, so having it on the private `main` is not the same as having it published.